Kwame tracks colleagues' asks for a higher Claude spending cap in a shared notes file, and he wants his team's internal bot to show them instead. The Anthropic TypeScript SDK exposes these as spend limit increase requests, a beta resource at `client.beta.organization.spendLimits.increaseRequests`.

`list({ ...params })` calls GET /v1/organizations/spend_limit_increase_requests and returns `BetaSpendLimitIncreaseRequestsPageCursor`, a paged list. `retrieve(spendLimitIncreaseRequestID)` calls GET /v1/organizations/spend_limit_increase_requests/{spend_limit_increase_request_id} and returns one `BetaSpendLimitIncreaseRequest`.

```typescript
// client: Anthropic TypeScript SDK client
const requests = await client.beta.organization.spendLimits.increaseRequests.list({ ...params });
const request = await client.beta.organization.spendLimits.increaseRequests.retrieve(
  spendLimitIncreaseRequestID,
);
```

When Kwame writes HTTP mocks for his tests, he has to use the real URL. Although the SDK nests `increaseRequests` under `spendLimits`, the HTTP path segment is `spend_limit_increase_requests`, directly below `/v1/organizations/` and not nested under `spend_limits`.